**An empty meeting on the calendar**

Olivia, a platform engineer, blocked time to follow the Model Context Protocol (MCP) community's authorization meeting. One week nothing seemed to happen, and she wondered whether the series had been moved or ended.

Her meeting is the Auth IG Call of the MCP Authorization Interest Group. It runs for 45 minutes in a fixed slot every 2 weeks, and each session is built from its agenda. Usual items are problem pitches, progress on SEPs or ext-auth drafts, demos of prototypes or reference implementations, and deployment or interoperability reports from implementers of a shipped extension. When the agenda is thin, the call is cancelled in its agenda thread in `#auth-ig`, and the slot is kept for next time. Olivia can leave the recurring entry in place and check that thread before each call.